A script that lists Claude API keys through the Admin API will still see keys that were permanently deleted, so presence in List API Keys doesn't show that a key is usable. Deleted keys are marked `"archived"`, disabled keys are marked `"inactive"`, and a key that has been re-enabled is marked `"active"`. All three values are found in the key's `status` field.